Ten minutes after IT reported "done," the developer of a film festival's schedule assistant still sees Google's block page. She starts drafting a message asking the administrator to redo the whole configuration.

A block that lingers for minutes doesn't show that the administrator made a mistake. The festival uses Claude Models on Google Cloud (Anthropic managed), and Google handles its Claude Console as a third-party app that an administrator allows in the Google Admin console. Once the administrator clicks **Finish**, the changes can take up to 24 hours to take effect. The developer can try again later in that window by clicking **Open Claude Console** on the Claude page in the Google Cloud console. She also needs `roles/claude.admin` on the project, the only predefined IAM role that opens the Claude Console.